Reading or removing a single spend limit in the Claude API starts with that limit's ID. The beta Spend Limits endpoints take the ID as the last segment of the path, after `/v1/organizations/spend_limits/`. Sending `GET` to the result retrieves the limit, and sending `DELETE` deletes it. These operations are named Get Spend Limit and Delete Spend Limit.

```
# retrieve by ID
GET /v1/organizations/spend_limits/{spend_limit_id}

# delete
DELETE /v1/organizations/spend_limits/{spend_limit_id}
```